**Output token details and mid-conversation system blocks in C#**

Details about output tokens appear under `usage` in a field named `output_tokens_details`, written in full as `usage.output_tokens_details`. The Anthropic C# SDK began supporting that field on 2026-05-28. On that date it also gained system blocks that sit in the middle of a conversation, plus the `claude-opus-4-8` model identifier. The release that delivered the three together was version 12.24.0.